**`client.beta.organization.webhooks.list()` in the Python SDK**

`client.beta.organization.webhooks.list()` lists your organization webhook endpoints, the URLs where Anthropic sends events about your Claude API organization. The feature is in beta, and the Python SDK sends the beta header for you. This example uses an Admin API key stored in the `ANTHROPIC_API_KEY` environment variable.

```python
import anthropic

client = anthropic.Anthropic()

endpoints = client.beta.organization.webhooks.list()

for endpoint in endpoints:
    print(f"{endpoint.id}: {endpoint.url} ({endpoint.state})")
```